**How Claude Sonnet 5 treats restrictive code-review instructions**

Claude Sonnet 5 might obey review instructions such as "only report high-severity issues," "be conservative," or "don't nitpick" more faithfully than earlier models did. The investigation can be just as thorough, and the model can still identify the bugs. What changes is the reporting: findings that Claude Sonnet 5 determines to be below the stated bar might be left out. Fewer investigations are converted into reported findings, and lower-severity bugs are the ones most affected.